**Q: Out of curiosity, how limited were MCP tool schemas before they were aligned with JSON Schema 2020-12?**

They were quite narrow. Before SEP-2106, the Model Context Protocol (MCP) proposal created on 2026-01-06, the `inputSchema` describing a tool's arguments permitted just three fields: `type`, `properties` and `required`. That left no room for composition keywords such as `anyOf`, `oneOf` and `allOf`, so more sophisticated object validation could not be expressed. The `outputSchema` describing a tool's output had a matching limit: it was held to `type: "object"` with only `properties` and `required`, even though the specification claimed to support "JSON Schema." SEP-2106, now Final, loosened both fields, and the current MCP specification states today's requirements.